A holiday gift-guide generator paused all Claude calls as soon as its encryption key began to be refused. The team fixed the key's permissions two days later and decided to resume only after Anthropic announced a recovery. They are still waiting.

The announcement might never come. With organization webhooks on the Claude API (beta, header `webhooks-2026-10-07`), events about a customer-managed encryption key depend on traffic. If no request uses the key within about a day of the last refusal, Anthropic stops waiting for a success, and `external_key.recovered` might not be sent. An unused key might likewise never produce `external_key.failed`, because Anthropic sees a refusal only when a request uses the key.

The team should confirm the fix itself: call `POST /v1/organizations/external_keys/{external_key_id}/validate` again, then send a Messages API request in each workspace whose `external_key_id` matches the key.